The `_schema` suffix is a recommended naming pattern for Claude API tools written in Python. Each variable that holds a tool's schema takes the name of its function followed by `_schema`. The pattern keeps schemas organized and makes each one easy to match with the function it describes.

```python
def get_current_datetime(date_format="%Y-%m-%d %H:%M:%S"):
    if not date_format:
        raise ValueError("date_format cannot be empty")
    return datetime.now().strftime(date_format)

get_current_datetime_schema = {
    "name": "get_current_datetime",
    # ... rest of schema
}
```